# What each gap costs: missing tools and failed builds in code-modernization preflight

The `modernize-preflight` command in the code-modernization plugin looks for several kinds of shortfall, and they differ in consequence. In Check 2, Claude is told to test for analysis tools with `command -v`, note the version, and supply the platform's install one-liner for whatever is absent.

| Missing tool | Commands that use it | Result |
|---|---|---|
| `scc` (or `cloc`) | assess | LOC and complexity fall back to `find` + `wc`; the COCOMO index gets coarser |
| `lizard` | `assess --portfolio` | complexity is estimated from decision-keyword counts |
| `python3`, 3.8 or newer | map, extract-rules, verify, report | the dependency scripts, shard builder, proof scripts and HTML report can't run |

The first two gaps lead to fallbacks, while the third stops scripts outright. On Windows, Python 3 may be called `python` or `py -3`.

Build problems come from Check 3's smoke test, a trial compile and build of the actual code. The command describes a failed smoke test as its most valuable output and has Claude report the real error and diagnose it, for instance a missing copybook or include path, a missing dialect flag, or a dependency the standard feed cannot resolve. A project build that is impossible, because there is no build system or the stack is a mainframe one with no local runtime, counts as a fact and not a failure. Equivalence between old and new code then falls back to recorded traces.

None of these results ends the run. Claude is instructed to carry on through every check and deliver one complete readiness report, because unnoticed gaps surface later as silently degraded metrics, tests that can't run and wrong dependency maps.